A junior marketer at a luggage brand has been given an AI tool for the company's Facebook and Instagram ads and is unsure how to phrase requests. He wants concrete examples of what he can type.

The Claude marketplace listing for Lena, a plugin by Extuitive, supplies sample prompts under "Try," written in plain language. Four of them span different kinds of work:

- "Build a prospecting campaign with these three creatives."
- "Pause the ad sets with CPA above $40."
- "Which hooks drove the lowest CPA in the last 30 days?"
- "Find every video where the product appears in the first 3 seconds."

CPA stands for cost per acquisition, and a hook is the opening of a video. The first prompt builds a campaign, the second updates ad sets, the third links creative to performance, and the fourth searches videos by what they show.